# Note to a new teammate: how our Claude Opus 5.5 agent handles history

Welcome. Before you change the conversation loop, here is the reasoning behind it.

Our agent calls the Claude API with Claude Opus 5.5, a model with preserved thinking. That is why the loop stores each assistant turn and returns it untouched. Please don't strip thinking blocks to save space: doing so can make a request fail, or cost us extra output tokens.

When history has to shrink, the server does the work. We use server-side compaction, whose threshold stops a long loop from carrying everything forward. It stands in for the pruning code that an application might otherwise contain, because the API doesn't count it as rewriting a tool result. Server-side context editing, which clears stale tool results, is treated the same way.

Compaction has one subtlety. Any turns we keep after its summary follow their own rules about when thinking is sent back and when it is removed, and those requests can still fail. Learn those rules before editing that branch.

Expect savings only from long sessions. Anthropic's figures come from an issue-triage agent on an earlier model without preserved thinking:

| Lever | 20-issue run | Long run |
| --- | --- | --- |
| Compaction | little or no saving | 32% cheaper |
| Context editing | 73% more expensive | no change |

Since those numbers describe a different model, treat them as a guide to what to test on ours. If you experiment with context editing, remember that every clear costs a cache write, and have it clear rarely and in large batches.